**Q: My agent only sometimes needs computer use. Can I define that tool in a system message at the moment it's needed, like my other tools?**

Not during the `inline-tools-2026-09-15` beta on the Claude API. That beta lets you define tools by value, placing the full definition in a `tool_addition` block within an appended `role: "system"` message, but the computer use and browser use tools are excluded from being defined in a message.

You can still bring them in partway through. Declare them in the `tools` array, which you keep identical from the first request onward, and add them by reference when the time comes. The same `inline-tools-2026-09-15` header covers changes by reference, so `mid-conversation-tool-changes-2026-07-01` isn't needed for that step.